**Q: Half my team doesn't use Claude. How do I hand them a doc or slide deck I made in it?**

Export it. Docs made in Claude export to Word, PDF, or Google Docs. Decks export to PowerPoint, PDF, or Google Slides. Anthropic listed these formats for teammates who don't use Claude in its November 12, 2026 article "Using Claude Opus 5.5 as your daily driver for knowledge work." PDF is available for both kinds of file, so a written analysis and the board slides built from it could both be shared that way.